A freelance marketer pays for Claude and has heard that it can produce slide decks and landing pages. He wants to know whether his plan includes this and whether he has to go to a separate site.

The product is Claude Design, Anthropic's tool for visual work with Claude. According to a July 24, 2026 article by Nate Parrott, a product designer at Anthropic, it works inside any conversation with Claude, including Claude Code (Anthropic's coding tool) and the Artifacts tab. It is in beta on paid plans: Claude Pro, Max, Ultra, Team, and Enterprise. If the marketer is on one of those five, he can ask for a design in a conversation he already has open. For people who already work at claude.ai/design, Parrott says nothing changes.